**Does a second copy exist? EFS data outside the customer's bucket**

Under Enterprise Frontier Safeguards (EFS, in beta), whether Anthropic holds something outside a customer-owned bucket has a different answer for Safety Correspondence than for Sealed Safety Data.

Safety Correspondence consists of Safety Cases, Safety Notices, and the customer's Safety Case Responses. Anthropic keeps a record of it no matter where the Safety Cases are delivered, and authorized Anthropic personnel can read that record. It contains no prompts or responses, which matches the correspondence itself. A Safety Case is made of identifiers and details, for example status, timestamps, policy categories, and any enforcement action taken, and it only references the related Transcripts, the readable copies of prompts and responses.

Sealed Safety Data, the prompts, responses, and model reasoning encrypted in Anthropic's format, has no substitute destination. When a write to an Amazon S3 or Google Cloud Storage bucket fails, Anthropic retries for a limited time and doesn't send the data to Anthropic-managed storage instead. Data that still hasn't arrived is deleted, which is why a customer should contact its Anthropic account team the moment a failure is noticed.

Google Cloud Storage shows how final the loss is. For a request sent at noon on Monday, the bucket needs to be restored by roughly 10 a.m. on Wednesday, about 46 hours later, with each workspace still on that bucket. Missing either condition can cost the data. Anthropic stops retrying by about noon on Thursday, about 72 hours after the request, and then deletes the data, which nobody can recover.